# Questions and answers: a leak on an MCP tunnel marked "This is a beta tunnel"

These answers concern research preview MCP tunnels in claude.ai, managed by an organization's Owners.

**My tunnel has a Beta badge. Is this my procedure?**
The badge doesn't settle it. Go by the banner or token on the tunnel's page. This procedure is for the banner "This is a beta tunnel."

**The page has no banner and no Beta token, only a Tunnel token. What then?**
That is what an organization without access to MCP tunnels sees. If you can show the value of the **Tunnel token**, this procedure applies. If rotating is all you can do, use the **Beta token** steps.

**How is access cut off?**
After any leak, an Owner goes to the **Tunnels** page and uses **Manage keys** under **Tunnels API** to revoke each active Tunnels API key. In **Organization settings > Connectors**, an Owner removes every custom connector that points at the tunnel domain. The Owner then archives the tunnel, and you contact your Anthropic account team.

**Can the archived tunnel be restored?**
No. Archiving is permanent.

**What do I need before building a replacement?**
A new tunnel requires access to MCP tunnels. If the old tunnel's page showed no banner, ask the account team for that access when you report the leak.

**Is anything left afterward?**
Possibly. If a private key, cluster, or host could be exposed, respond as for a compromised MCP tunnel; that procedure handles an exposed Owner's account too. If none of those three is at risk but an Owner's account is, secure it and check each tunnel.